A developer improved a release-notes plugin in the GitHub repository that feeds his company's Claude marketplace on an Enterprise plan. He pushed the change, but teammates still see the old behavior.

A GitHub-synced organization marketplace changes only when a sync runs. After the push, an owner opens Organization settings > Plugins & skills, clicks the "Marketplaces" tab, finds the marketplace and clicks "Update." The sync brings the plugins in line with the current state of the repository. Each changed plugin is saved as a new version, and earlier versions stay in its version history.

If an owner has enabled "Sync automatically," a sync also runs whenever a pull request is merged into the repository's default branch. A direct push to that branch triggers one too, but only once the repository's webhook is set up.